# Alert rules for monitoring plugin content scans

Content scanning is an organization setting in claude.ai for Claude Enterprise. It is not offered to organizations using customer-managed encryption keys or zero data retention. These rules are for a monitor that reads the Plugins API while scanning is on and inspects the `content_scan` object.

**Rule 1: alert when the served version is withheld.** Fire when `status` is `processing`, when a `completed` scan has `assessment` `fail` or `unknown`, or when `status` is `errored` with a `reason` other than `scan_unavailable`. Members have no plugin in these states, because no earlier version is served as a fallback.

**Rule 2: flag `scan_unavailable` as undetermined.** With `status` `errored` and `reason` `scan_unavailable`, the response does not show whether members are denied the plugin. A request to serve such a version checks the scan again, and the result decides the response: `503` means the result is still unavailable, and `400 scan_failed` means the scan could not run.

**Rule 3: stay quiet on `null`.** `content_scan: null` means the version was never scanned, perhaps because it was stored before scanning was turned on. The scan does not withhold it, and it is allowed as the served version.

**Rule 4: do not report "members have access" from the scan alone.** After `pass` or `warn`, an organization-owned plugin's installation settings must still make it available to the member.

**Rule 5: read waiting versions separately.** The plugin object carries only the scan of its served version. A waiting version is one that is stored pending its scan while the served version stays unchanged. Fetch it with `GET /v1/organizations/plugins/{plugin_id}/versions/{version}` to see its own result.